**Q: API refused async tools on my Anthropic deployment in Terraform. Why, and how do I check beforehand?**

The likely cause is a model without support for them. On `anthropic_beta_deployment` in the Anthropic Terraform provider, the API refuses this setting if a model that the agent can use doesn't support async tools:

```hcl
async_tools = { enabled = {} }
```

Async tools let the agent keep working and respond to messages while its tool calls run. To check support, read the `anthropic_models` data source, where each item reports it as `capabilities.async_tools.supported`. Check every model that the agent can use, since one unsupported model is enough for the refusal.